The cold-start-interview skill of Anthropic's product-legal plugin tells Claude, after writing the practice profile, to offer a tailored list of what the plugin does best:

- `/product-legal:launch-review` takes a product requirements document (PRD) and returns a review memo against the review framework and risk calibration.
- `/product-legal:is-this-a-problem` triages a Slack question into fine, needs a real look, or stop.
- `/product-legal:marketing-claims-review` checks copy for claims needing substantiation, comparatives, superlatives and promises the product can't keep.

The offer is skipped if the user already named a concrete first task during the interview.